Before she writes any code, Olga, a systems administrator, wants a one-line terminal test proving that her new key can fetch the contents of something an employee created with Claude.

The Compliance API's Download Code Artifact Content endpoint answers a plain `curl` call. She puts the Artifact's tagged ID (for example `cart_abc123`) in `ARTIFACT_ID` and her Compliance API key in `ANTHROPIC_COMPLIANCE_API_KEY`, then runs:

```bash
curl https://api.anthropic.com/v1/compliance/apps/code/artifacts/$ARTIFACT_ID/content \
    -H 'anthropic-version: 2026-10-21' \
    -H "Authorization: Bearer $ANTHROPIC_COMPLIANCE_API_KEY"
```

The key travels as a Bearer token in the `Authorization` header, alongside `anthropic-version: 2026-10-21`. The body streams in chunks without a `Content-Length`. If the Artifact turns out to be a Claude Doc or a Claude Sheet, this form fails with a `422`, and Olga needs to add `multi_file_format=zip` as a query parameter.